At a freight company, Tomasz manages delivery for a small software group. Every idea goes first to analysts, who write formal requirements. Designers then read those requirements and work back to a design. By the time it reaches developers, weeks have passed and some of the original idea has gone missing.

Claude Academy's AI-native SDLC playbook describes this traditional arrangement: two phases run by two teams. The split exists for accountability, but it is slow and lossy. The playbook's requirements and design play puts both phases into a single prompted Claude session.

The input is intent.md, the approved file stating what is being asked for. Claude reads it and produces one requirements and design spec. That spec is constrained by the organization's skills (its policies for brand, security, compliance and UX), and areas of concern are flagged in it.